After his company switched off API key authentication, a backend developer has signed in to Claude Code three times. Each sign-in with his claude.ai account succeeds, and each time the next request fails again with "Your organization has disabled API key authentication".

The repeated sign-ins can't work yet because of the order in which Claude Code picks a credential. Environment variables and the `apiKeyHelper` setting, which points to a script that supplies a key, both take precedence over `/login`. While either one is still supplying a key, Claude Code keeps sending that key and the API keeps rejecting it.

He needs to remove the source first: unset `ANTHROPIC_API_KEY`, or take `apiKeyHelper` out of `settings.json`, depending on which one the message names. Running `/login` comes after that. The message itself appears in Claude Code v2.1.169 or later.